After some months away, a freelance web developer returns to Claude Code and notices that it no longer asks him to approve every command. He wonders whether he switched off a safeguard by accident.

The likely explanation is a change in the default. Anthropic's article of August 7, 2026, "Running auto mode in production", states that auto mode is now the default setting in Claude Code. In auto mode, the user is not asked to approve every command an agent wants to run. A classifier does the checking: it evaluates each action and blocks the ones that look potentially harmful. This differs from skipping permission checks entirely, because each action is still evaluated before it goes through. The developer sees fewer prompts because the classifier has taken over the review that he used to do by clicking.